**Worked example: five speed-up ideas for a Claude API support agent, and what each one is tested on**

A team runs a support agent on the Claude API and has five ideas for cutting the wait per completed task. The project has an eval, a set of tasks scored for quality. For each idea, the team picks the cheapest measurement that can see the effect.

1. **Remove commentary between tool calls.** The model's output changes across the whole task, and in an agent shorter replies change what happens next. Anything that alters what the model sees or writes across a task goes through the whole eval.
2. **Cache the long system prompt, static content first.** Prompt caching can be timed on one request shape with a timing probe.
3. **Adjust a per-call setting or shorten the prompt.** The same single-request probe can time these.
4. **Make a change that acts on the shape of traffic.** The place to see its effect is the logs.
5. **Put a limit on long-running work.** The team measures the limit's effect with a count on runs it has already recorded. A stop that fires costs an answer.

Suppose the probe for idea 2 comes back faster. The team has learned something about seconds and nothing about answers, since a timing carries no information on quality. The caching change still has to meet the eval before anyone calls it a win. This applies even to changes that add no cost, because "adds no cost" describes dollars and says nothing of whether answers stay the same.